Every conversation in a travel agency's booking bot is different, so its developer sees nothing worth reusing in what customers type. Yet each call to the Claude API opens with the same long standing instructions and the same set of functions for searching flights and hotels.

Those two parts are the system prompt and the tool definitions, and they are excellent candidates for prompt caching, which stores Claude's processing work for follow-up requests. They rarely change between requests, and they are often where caching gives the most benefit. The developer adds a cache breakpoint in two places, the last tool definition and the system prompt block, using the same field in each:

```json
"cache_control": {"type": "ephemeral"}
```

Both are then cached. Later requests reuse the work as long as that content stays identical and arrives within the cache lifetime, 5 minutes by default.